Running the Claude for Healthcare skills behind a customer's workflow engine, rather than in an interactive Claude Code session, is the intended job of a set of templates that have not been added yet. Their skills would match those in the plugins of Anthropic's anthropics/healthcare GitHub repository, with only the deployment changing. These are the `agent.yaml` templates for the Managed Agents API (`/v1/agents`), for which the repository reserves its `managed-agents/` directory.